**Reference: The 13 Tools Listed for the Apollo.io Connector for Claude**

The Claude marketplace listing for Apollo.io names 13 tools, and every name begins with `apollo_`. The groups below sort them by the action and the object in each name.

**Enrichment, three tools**

```
apollo_enrich_organization
apollo_enrich_person
apollo_bulk_enrich_people
```

Enrichment is the addition of details to a person or company. One name covers an organization, one covers a person, and one covers people in bulk.

**Search and lookup, five tools**

```
apollo_search_people
apollo_search_organizations
apollo_search_contacts
apollo_search_sequences
apollo_get_job_postings
```

Four of these names use the verb "search" and one uses "get". People and contacts have separate search tools. According to the listing, people in Apollo's database can be searched by title, seniority, location, and time in role, the last being how long someone has held a position.

**Contacts, two tools**

```
apollo_create_contacts
apollo_update_contacts
```

**Sequence membership, two tools**

```
apollo_add_contacts_to_sequence
apollo_remove_contacts_from_sequence
```

A sequence is a series of outreach emails arranged in steps. One tool's name describes putting contacts into a sequence, and the other describes taking them out.

**Email accounts, one tool**

```
apollo_list_email_accounts
```

The word "contacts" appears in five of the 13 names: the search tool for contacts, the create and update pair, and the add and remove pair. The word "organization" appears in two, once in the singular for enrichment and once in the plural for search.